**Showing already formatted text in a Claude Code mod**

Suppose a Claude Code mod holds a string with headings, lists and bold words already written in Markdown syntax, and it should look like one of Claude's replies. The interface element for that job is `Markdown`. It differs from the `Text` element in where the content goes: `Text` reads its string from `children`, while `Markdown` expects the string in `text`. In JavaScript the two calls look like this:

```javascript
Text({ children: ['Plain text'] })

Markdown({ text: '## Release notes\n\n- Faster start\n- Fewer prompts' })
```